# Four mistaken beliefs about `model` settings in Claude Managed Agents

An agent's `model` field can be an object with `id`, `effort`, `speed` and `inference_geo`. Each belief below sounds reasonable and is wrong.

**"A session override only changes the fields I mention."** A per-session `model` override is not merged with the agent's object. It replaces that object whole. Suppose the agent stores this:

```json
{"id": "claude-opus-5-6", "effort": "high", "inference_geo": "us"}
```

An override of `{"id": "claude-opus-5-6"}` names the same model, yet the session runs at that model's default effort level and has no geography pin.

**"Leaving `inference_geo` out is a way of choosing `"global"`."** The field accepts two values, `"us"` and `"global"`, and omitting it selects neither. An agent without a value is unpinned. Each of its model requests uses the workspace's default inference geo at the moment of serving, whatever that default happens to be.

**"A pin that was accepted once stays accepted."** The workspace's `allowed_inference_geos` list decides which pins are permitted, and it can be narrowed later. Existing pins receive no grandfathering when that happens, because workspaces depend on them for compliance. A pin that has dropped off the list blocks new sessions from the agent and stops running sessions from taking more turns.

**"All five effort levels work on any model."** The level names are `low`, `medium`, `high`, `xhigh` and `max`, written either as a string like `"high"` or as an object like `{"type": "high"}`. A model may not support every one, and a session override that asks for an unsupported level returns a 400 error.